Opening hours, recent reviews and other current travel details have to be looked up for an itinerary to be accurate. Claude gets them through web search, which a user should make sure is turned on before asking for a trip plan. People with the new Claude experience will not find a toggle for it, since Claude there runs searches whenever they would be useful.